For restricted data, a user of Anthropic's warehouse analytics agent is meant to receive a query and no results. Claude writes the SQL and hands it over, and the user executes it personally. Anthropic labels this instruction "PII protection" in the skeleton of its main warehouse skill, which appears in the appendix of "How Anthropic enables self-service data analytics with Claude" (June 3, 2026).